Claude in Chrome is a browser extension that Zero Data Retention (ZDR) on Claude for Enterprise does not cover, so it follows standard data retention policies. With ZDR enabled, the extension is not available in Claude Code. Members of the organization can still use Claude in Chrome outside Claude Code, provided their organization allows it.